**Q: Does it matter whether `timeout` goes on the client or on the single call, if my goal is to disable the SDK's `max_tokens` guard?**

Either place works, and so does any value. The Anthropic TypeScript SDK normally refuses a non-streaming Messages request with `max_tokens` above 21,333 by throwing an `AnthropicError`. Once a `timeout` (in milliseconds) is set on the client or on the request, that long-request check is off.

```typescript
// Client-wide
const client = new Anthropic({ timeout: 60 * 1000 });
```

Per request, pass `{ timeout: 120 * 1000 }` as the second argument of `client.messages.create()`.

Choose this only if you can neither stream nor reduce `max_tokens` to 21,333 or less. The value still limits each attempt, and for a non-streaming request it covers the whole time that Claude takes to respond.